**Q: What should I put in the instructions for a Claude sales territory project? I worry about unsupported figures and about internal numbers ending up in front of a customer.**

Project instructions apply to every chat started in the project, so both rules belong there. Copy this example and change the details to match your team:

```
State a fact or figure about an account only if it is in a project file, my email, or the CRM, and put the source and its date beside it. Mark anything else as unconfirmed.

Keep internal numbers such as pipeline coverage, deal size, forecast category, and discount limits out of anything a customer could read. Don't send or update anything without asking me first.
```

The first paragraph handles sourcing. The second keeps internal numbers out of customer material and tells Claude to ask before sending or updating.